A moderator of an online trading group saw a member post a Hyperliquid wallet address and claim an unbroken run of wins. She wanted to check the record before others in the group started copying the account.

Coinversa Pulse, a plugin in the Claude marketplace, lets a user ask Claude to profile any Hyperliquid wallet. The listing's own example reads: "Profile any wallet: PnL, win rate, biggest wins and losses, drawdown." PnL is profit and loss. The moderator could give Claude the address and ask for those measures, then compare the wallet's win rate and its largest losses with the member's boast. This works because, according to its listing, Coinversa Pulse tracks every Hyperliquid wallet and covers full trading history. She needed only a free Coinversa account to connect.